# Briefing: false green on the required Claude Security check

**Background.** In the GitHub Actions workflow for the Claude Security plugin, merges are blocked only when the failing job is a required status check. The sample pull request workflow intends its first job, `claude-security`, for that role. The job fails unless its verdict is `pass` or the run passes without a verdict, which is recorded as `skipped`.

**The risk.** According to the plugin's CI guide, a required check can turn green on a commit whose scan failed. A manual run can cause this, and so can a re-run or another pull request with the same head.

**Workflow layout.** The `schedule:` and `workflow_dispatch:` triggers belong in a second workflow whose job carries another name. The guide's scheduled sample follows this rule. It is saved as `.github/workflows/claude-security-scheduled.yml`, and its job is called `claude-security-scheduled`:

```yaml
on:
  schedule:
    - cron: "23 4 * * 1"
  workflow_dispatch:

permissions:
  contents: read

jobs:
  claude-security-scheduled:
    runs-on: ubuntu-24.04
    timeout-minutes: 360
```

That cron fires on Mondays at 04:23 UTC on the default branch, and the manual trigger runs on a branch that you choose. Only GitHub-hosted Linux runners work. Two further layout rules apply to pull requests: run a single copy of the job, and never build a step's name from a pull request's text.

**Base branch events.** Once a pull request's base branch has changed, an older run should not be re-run. When the base branch has been force-pushed, or the base was changed with `GITHUB_TOKEN`, push a commit.

**External branches.** For a pull request whose branch is in another repository, such as a fork, the job should not be skipped, since a skipped job counts as passing.